**Colors that follow light and dark mode**

An MCP App running in Claude can get backgrounds, text, and borders that adjust to light or dark mode automatically by referencing CSS custom properties from the host client. The same set includes ring colors, along with semantic accents like info, danger, success, and warning for signaling status.

```css
.button {
  background: var(--color-background-inverse);
  color: var(--color-text-inverse);
}
```

These properties are the color tokens that Claude provides to MCP Apps, the interactive interfaces that appear in its conversations.